A recruiter cares about how a resume looks on the page, which a text dump cannot show. She wants pictures of each page of the Word file. The docx skill in the resume-generator demo of the anthropics/claude-agent-sdk-demos repository converts Word documents to images for visual analysis in a two-step process.

The first step turns the DOCX into a PDF:

```bash
soffice --headless --convert-to pdf document.docx
```

The second step turns the PDF pages into JPEG images:

```bash
pdftoppm -jpeg -r 150 document.pdf page
```

The result is a set of files such as `page-1.jpg` and `page-2.jpg`, named from the prefix `page`, at 150 DPI. The skill lists LibreOffice as its dependency for the PDF conversion and Poppler for `pdftoppm`, the tool that converts a PDF to images.